# A conversation between two admins checking an EFS setup

Tomás, a cloud admin, created the Cloud Storage bucket. Hana, an Organization Admin, turned on Enterprise Frontier Safeguards (EFS), which is in beta, for a new workspace on Claude Models on Google Cloud (Anthropic managed). No other workspace writes to the bucket.

**Hana:** The test requests are out, with nothing sensitive in them.

**Tomás:** Which workspace ID did they carry?

**Hana:** The ID of the workspace I made for EFS. The tests need it, and so does every request after today that EFS is meant to cover.

**Tomás:** A new object has landed in our organization's folder, under `safeguards-data/slab/`. Can I record that Transcripts and Safety Cases are being delivered?

**Hana:** No. Those objects are Sealed Safety Data. They aren't evidence for Transcripts or for the Safety Cases that our team now has to review.

**Tomás:** Then what else do we look at?

**Hana:** There's a second check, in the Claude Console. I open https://platform.claude.com/settings/workspaces, select the workspace, and read **Cases, transcripts** under **Data retention**. It should show our bucket, and it does.

**Tomás:** What would we have done if it didn't?

**Hana:** With the field missing, or with any other value in it, we'd hold real traffic and contact our Anthropic account team.

**Tomás:** So both checks have passed. Do we switch now?

**Hana:** One condition remains. Ten minutes have to pass after the first new object arrived, and we send only test requests in that time.

**Tomás:** And if this bucket had already been receiving data from another workspace?

**Hana:** Your new object wouldn't have shown that my change took effect. We'd have asked the account team before sending real traffic.